A subtitle-timing agent for a film school works purely on files that students upload, yet its logs show it looking things up online. The developer left the network open for convenience and is also weighing a move to the school's own servers. In Claude Managed Agents, neither arrangement restrains the `web_search` and `web_fetch` tools: `unrestricted` networking (full egress except for a general safety blocklist) and self-hosted environments (`config: {type: "self_hosted"}`, where tool execution happens in a container the developer controls) do not limit them. Only `limited` networking applies the environment's `allowed_hosts` to these tools, which run on Anthropic's servers. Both tools should be turned off unless the job needs the web, and subtitle timing does not. The developer sets `enabled: false` on the `configs` entry for each of the two tools in the agent toolset.